An energy-monitoring company's architecture note says only "Claude via AWS." A developer must add an agent in Managed Agents that investigates usage spikes and reasons through its findings, and she needs to learn whether that one line tells her enough.

It doesn't, because AWS has several offerings, and support for thinking (Claude's reasoning before it answers) differs among them:

| Offering | Thinking listed for |
| --- | --- |
| Claude Platform on AWS | Messages API, Managed Agents |
| Amazon Bedrock | Messages API |
| Amazon Bedrock (bedrock-runtime) | Messages API |

Every listing covers all models. For the agent, Claude Platform on AWS is the AWS offering that fits; thinking is always on in Managed Agents and the agent has no `thinking` field. If the company is on either Bedrock offering, she gets thinking through Messages API requests, where it is on by default.